One hundred participants fit comfortably on a single small instance, by the README's own account, and the traffic behind that figure is light: one WebSocket per bot, small JSON tool-call messages arriving at roughly 1–10 a minute per running agent, and browsers polling the cast view (the leaderboard page) every 2–10 seconds. The claim concerns the event server of Agent Battle, the Claude Managed Agents Minecraft workshop demo in anthropics/cwc-workshops.